Large samples often yield differences that are unlikely to be chance results yet are too small to affect any business decision. Such a result has statistical significance, since chance is an improbable explanation, but it lacks practical significance, which requires a gap big enough to matter to the business. Claude is given this distinction by the statistical-analysis skill, a part of the Data Analyst plugin in the anthropics/knowledge-work-plugins repository.